**Q: Surely fixing one sentence in a tool description mid-conversation is harmless? The tool name and behavior are the same.**

It isn't harmless on Claude API models with preserved thinking, which include Claude Opus 5.6 and Claude Haiku 5.5. The `tools` parameter comes ahead of all the thinking in a conversation, so a change there invalidates the thinking already produced. Rewording a single sentence of a description is enough to do it, and so is adding or removing a tool.

Deferred tools are the exception to that rule. Otherwise, send the same `tools` value on every request of the conversation. To add or remove a tool along the way, append a system message with a `tool_addition` or `tool_removal` block and send the matching beta header.